To let Claude reach a private identity provider for a greenhouse-sensor MCP server, a developer is tempted to find and replace every hostname in the provider's metadata with the tunnel address.

A blanket replacement is wrong for split metadata, the Claude Enterprise method that publishes separate hostnames for OAuth through an MCP tunnel. A tunnel hostname accepts connections only from Claude, so each entry follows its caller:

- **Claude:** `issuer`, the token and registration endpoints, and any revocation or userinfo endpoint use the route's tunnel hostname, such as `https://auth.abc123.tunnel.anthropic.com`.
- **Browsers:** `authorization_endpoint` uses a hostname that browsers can reach, such as `sso.example.corp`.
- **The MCP server:** `jwks_uri` and any introspection endpoint remain on a hostname reachable from the MCP server.

He changes only the first group to the tunnel hostname and confirms that the other two are reachable by their own callers.